Zero Data Retention (ZDR) for Claude Code on Claude for Enterprise is limited to Anthropic's direct platform. It governs what Anthropic stores from Claude Code sessions there, and it does not reach Claude deployments hosted elsewhere. Customers who run Claude on Amazon Bedrock, Google Cloud's Agent Platform, or Microsoft Foundry should consult the data retention policies that those platforms set.